**My `DELETE /v1/user_profiles/{id}` call to the Claude API came back with a server error. I tried again and got a 404. Did the delete fail twice?**

It didn't. A `404` on the retry tells you that the first delete went through even though it returned a server error. Once a user profile (the record for one of your end customers) is deleted, the user profile endpoints answer `404` for that ID, and your second request ran into exactly that.

Retrying was the correct move. For cleanup code, the rule is to retry a delete that returns a server error and to count a `404` on that retry as a completed delete.